**`match event.type` inside a thread stream (Python SDK)**

`match event.type` sorts the events coming from `client.beta.sessions.threads.events.stream`, the Python SDK call that streams one session thread in Claude Managed Agents (beta). The `"agent.message"` case walks `event.content` and prints `block.text` for each block whose type is `"text"`. The `"session.thread_status_idle"` case ends the loop when the thread's agent is awaiting input.

```python
with client.beta.sessions.threads.events.stream(
    thread.id,
    session_id=session.id,
) as stream:
    for event in stream:
        match event.type:
            case "agent.message":
                for block in event.content:
                    if block.type == "text":
                        print(block.text, end="")
            case "session.thread_status_idle":
                break
```